`stop_details` identifies the policy category after a Claude API on-demand compaction request (beta `compact-2026-09-04`) ends with `stop_reason` `"refusal"`, which means the request was declined. No summary is returned, and the application should carry on without one. The same course applies to `"end_turn"`, which on a compaction request means the summarization call returned no text. In both cases you can compact later in the conversation.